Nadia administers her company's Claude Platform organization and has restricted which network addresses may call the API. A colleague wants to connect an outside automation tool and charge its Claude usage to the company. Nadia asks whether her restrictions will cover that traffic.

They won't. Under linked billing on the Claude Platform, in beta since November 17, 2026, usage can be billed to the customer's organization, but requests run in the third-party platform's organization. Settings in the customer's organization, such as IP allowlists, encryption keys and data retention, don't apply to those requests. Nadia's allowlist would have no effect on calls the tool makes, even when her company pays for them. The controls the customer does have are approving each platform, setting a monthly spend limit and unlinking at any time.